# Review comments: a document-analysis coordinator on Claude Managed Agents

The change under review configures a Claude Managed Agents (beta) coordinator, the agent that delegates work within a session, on the `multiagent_20261001` type. It is meant to use dynamic workflows, runs that process work with many pieces, for large document sets, and to use only workers the team has defined. As submitted, it passes the roster of subagents to `sessions.create()`, omits `workflows`, sets `subagents.inline_agents` to `{"type": "disabled"}`, and has this `system` prompt line:

```
Start a workflow run for every request.
```

**Move the roster.** `multiagent` is a top-level field on the agent, and neither session creation nor `tools[]` is the place for it. Update the coordinator first, then create a session that references it.

**Spell out `workflows`.** Leaving it out at creation enables workflows on this type, which matches the intent. Please write the setting into the config regardless.

**Finish the worker restriction.** With workflows on, disabling `subagents.inline_agents` alone does not stop the coordinator from using agents that it defines itself. Set `workflows.inline_agents` to `{"type": "disabled"}` as well, and list the team's workers in `workflows.predefined_agents`.

**Keep the prompt line, but give it a condition.** An agent with workflows needs such a line, since the setting supplies the ability and the prompt says when to use it. "Every request" is unconditional, though, and each agent in a run consumes tokens. A possible replacement:

```
Start a workflow run when a request covers hundreds of documents. Handle smaller requests without a run.
```